**Which filesystem `BetaLocalFilePolicy` and `BetaNodeFilePolicy` check**

`BetaLocalFilePolicy` (Python) and `BetaNodeFilePolicy` (TypeScript) are the file policies shipped with the beta browser toolset in Anthropic's SDKs to confine uploads and downloads. They check paths on the filesystem of the process that runs the SDK. As a result, their protection extends only to a browser that shares that filesystem. A remote or hosted browser needs a different approach.